**Session approval for the eval runner command**

Allowing the eval runner command for the session is a preparation step in `/claude-api hillclimb`, the loop that improves a Claude-powered app by changing it and re-running an eval. Before the first unattended round, the user is shown the exact runner command and asked to allow it. With that approval in place, launching the runner does not raise a permission prompt that could stall a round while nobody is watching.